Product validation, early revenue or even profitability can come before a team scales up, Anthropic says of early-stage startups in 2026, when they center both technical and organizational development on AI as infrastructure. These companies are extremely lean on purpose, frequently a solo founder or a founder plus a few people. Older startups assumed they had to hire engineers, salespeople and ops staff, and headcount was read as evidence of momentum and a mature product. The contrast is drawn in Anthropic's "The founder's playbook: Building an AI-native startup."